**A conversation about experiments that say no**

*Junior engineer:* I dropped our Claude agent's effort to `low`. It's cheaper, but the pass rate dipped. Do I ship it?

*Senior engineer:* What limits did you set before you ran it?

*Junior:* None.

*Senior:* Set them first. Anthropic's searches with the Claude API skill's `hillclimb` command on tau2-bench retail judged changes against gates. The first started from Claude Opus 5 at 76.0%, put its pass-rate floor 2 points lower at 74.0%, and rounded that up to 43 of 57 held-out tasks. It even declined to run a prompt edit predicted to gain 0.5 tasks, because its adoption gate was 2 tasks.

*Junior:* And `low` effort passed?

*Senior:* On Claude Opus 5 it was kept. The second search started from Claude Sonnet 5 at default effort, 79.5% at $0.062 USD per task, with a floor of 45 of 57, or 78.9%, and a 15% cost gate. There `low` scored 77.2% and missed both. That search spent about 19 evaluation runs and $120 USD and adopted nothing. Both searches date from September 6, 2026, on those earlier models.

*Junior:* My other idea was for speed: tell the agent that time matters and show it an elapsed-time clock.

*Senior:* Test that too. Anthropic tried it with Claude Opus 5.5 on 70 research-level physics problems, four attempts each, using Python, a shell and a file editor in a sandbox with no network and no search tools. A single agent gave up 3.0 points for 7% less time and 4% lower cost on the typical, meaning median, problem.

*Junior:* I read 14% somewhere.

*Senior:* That's average time, and it all traces to one problem where the unchanged agent ran code for about half an hour per attempt. For a team of agents, typical time shifted 3% or less and the score didn't clearly change.